**What to send a customer so they can apply for EFS**

*I've got the user profile ready for a customer who applies to Anthropic for Enterprise Frontier Safeguards. What do I actually hand them, and does everyone need an enrollment link?*

Start by sending the customer the "Apply from a vendor's link" instructions. Then, when they're ready, create an enrollment link for the user profile that covers the customer's internal use. Not everyone needs one: skip the link if the customer tells you they have already linked that profile. If your product is a non-promptable offering, check which customers you can serve with Enterprise Frontier Safeguards (EFS) before you send links to anyone.